Claude Code has BAA coverage on Enterprise plans for the CLI and for the desktop app's Code tab in local mode, once the HIPAA configuration is applied. Anthropic's "The enterprise guide to securing coding agents" (November 23, 2026) also lists encryption options on cloud platforms: customer-managed keys in AWS KMS on Amazon Bedrock, CMEK on Google Cloud, or Microsoft Foundry's Hosted on Azure option.